To find what a business owes, Claude is told to combine open purchase orders from `list_purchase_orders` with `list_expenses` filtered to `status=unbilled`. What customers owe comes from `list_invoices` at `status=unpaid`, using the `due_date` on each invoice, with `response_option=1` for a summed balance. Cash on hand is the `current_balance` of every active account in `list_bank_accounts` added together, and `get_organization` returns the organisation record. These are the calls that Anthropic's cash-flow-snapshot skill, in the small-business plugin, uses when the connected ledger is Zoho Books.